Permission pop-ups in a construction-bid estimator worked fine until the team let the agent keep working while some calls were pending. Now estimators go long stretches without being asked anything, and parts of the bid stall.

The app shows its pop-up only on `session.status_idle`. In Claude Managed Agents (beta), that signal is unreliable when workflow runs are open or the session has async tools, since a call can wait for confirmation while the session stays `running`.

React to the call itself. When an `agent.tool_use`, `agent.mcp_tool_use`, or `agent.custom_tool_use` event arrives with `evaluated_permission` set to `ask`, answer it. In Python, with your own `approved_by_user` function:

```python
if event.type in ("agent.tool_use", "agent.mcp_tool_use", "agent.custom_tool_use"):
    if event.evaluated_permission == "ask":
        approved = approved_by_user(event.name, event.input)
        client.beta.sessions.events.send(
            session.id,
            events=[
                {
                    "type": "user.tool_confirmation",
                    "tool_use_id": event.id,
                    "result": "allow" if approved else "deny",
                },
            ],
        )
```

An approved custom call also needs its `user.custom_tool_result`.